**Asking for existing documents in the litigation-legal cold-start interview**

`/cold-start-interview` is the setup skill of the litigation-legal plugin in the GitHub repository anthropics/claude-for-legal. It tells Claude to assume that a company description, playbook, escalation matrix, style guide, handbook, jurisdiction list or matter portfolio is probably written down already. Claude should therefore prompt for a link or a paste before asking the user to type such information from memory. For anything longer than a sentence, the skill's default ask is "Paste a link or a doc, or give me the short version."